Every Monday, a recurring job summarizes clinic supply orders for office manager Beatriz. She cleared out the data she had brought over from her old computer, imported a fresh file, and noticed that the job still exists but no longer sits in her "Supplies" project.

This is expected in Claude Desktop on third-party (3P). Clicking **Remove** next to an earlier import, under **Import history** in **Settings > Import & export**, deletes the sessions, projects, designs, and slide decks from that import. Scheduled tasks stay, and so does other imported data, such as memory that doesn't belong to a project. A scheduled task in the Claude tab that belonged to a removed project loses its project, and a new import doesn't restore the link.

Deleting only the chats or tasks that are missing files, then reimporting, leaves projects and scheduled tasks in place.